A Claude app can show a cached chat without contacting Anthropic's servers, and it can fetch content in the background. Timing also differs among the mobile, desktop and web apps. The Claude Compliance API Activity Feed records each server load of a chat, file or project, with no deduplication, so the counts shift by platform and do not track screens viewed or messages sent. These load records, which are not confirmations of human viewing, are the `claude_*_viewed` activities: `claude_project_viewed`, `claude_file_viewed` and `claude_chat_viewed` among them.